**Why the claude-for-manufacturing downtime record must match exactly**

The downtime record in the claude-for-manufacturing plugin is a row in an existing log rather than a separate feed. The `daily-production-report` skill already reads downtime events from the plant's MES (manufacturing execution system) or historian export, and a record from `breakdown-diagnosis` joins that same log. If the two shapes differed, the report would have to reconcile them. The contract, `downtime-record.md`, warns that a reconciliation step between two sources of downtime is precisely how a stoppage gets counted twice or dropped.